Async tools, the Claude Messages API feature for answering a tool call now and sending its result later, are designed for custom tools that take minutes. Typical examples are a test run, a build, and a job on another system. They are a poorer fit for tools that return in seconds. In that case an ordinary tool result is simpler, since delivering a result later usually costs one more request and a response. The feature is available on select models, such as Claude Opus 5.